A help-center bot lets Claude open vendor support pages. Its URL check is a quick string-prefix test, which rejects `example.com` and `"back"`, and the developer assumes the Claude API screens out dangerous links anyway.

It doesn't. With the browser use tool (`browser_toolset_20260801`), the API doesn't filter the URLs Claude opens, so the application's `navigate` handler has to. The handler should work in this order:

1. Accept the history keywords `"back"`, `"forward"`, and `"reload"`.
2. Treat a URL without a scheme as `https://`.
3. Parse the URL with a URL parser rather than comparing a string prefix.
4. Refuse any scheme other than `http` or `https`, such as `javascript:`, `file:`, `data:`, or `chrome:`, with an error result.

Under these rules `example.com` loads as `https://example.com`, and a `file:` URL goes back to Claude as an error.